**Fields of the renewal-tracker register**

The renewal-tracker register is where the commercial-legal plugin in Anthropic's claude-for-legal repository records contract renewals. According to the plugin's saas-msa-review skill, which reviews SaaS agreements, the register expects twelve fields. The `renewal_mechanism` field takes a value such as "auto-renew annual", and `status` is set to `active`.

```yaml
counterparty:         [name]
agreement:            [title]
signed_date:          [ISO date]
initial_term_end:     [ISO date]
renewal_mechanism:    [e.g., "auto-renew annual"]
notice_period_days:   [integer]
cancel_by_effective:            [ISO date — initial_term_end minus notice_period_days]
price_on_renewal:     [mechanism as written]
annual_value:         [integer, if stated]
business_owner:       [email, if known]
clm_id:               [id if available]
status:               active
```